A staff engineer has two ideas for how Model Context Protocol (MCP) servers handle background jobs. One adds something new and leaves current behavior alone; the other would break existing implementations. His manager asks whose approval each one needs and how he might join the group.

In the MCP Tasks and Events Working Group, an additive spec change needs WG consensus first and Core Maintainer approval after it. A breaking or fundamental spec change follows the same path and also needs wider review. His first idea therefore has two steps, and his second has those two plus the wider review. If either idea needed the group to take on territory beyond its current scope, that scope expansion would require Core Maintainer approval. Joining is decided differently: approval of a WG Member is handled by WG Member sponsors.